Being part of the public Claude API does not guarantee that a route can be called on Claude Platform on AWS. The gateway denies public routes that are unavailable there. Availability is determined by whether the route has an assigned IAM action, in the way `GET /v1/models` has `ListModels`. The routes that have one make up the route-to-action mapping, and public routes absent from it are unavailable.